**How much free memory does the Claude Code installer need on Linux?**

Roughly 512MB. The install script states that figure itself after the Linux out-of-memory killer ends the `claude install` step:

```text
Installation was killed before it could finish (exit code 137). This usually means the system ran out of memory.
Claude Code needs roughly 512MB of free memory to install. Free up memory, then run this script again.
```

That number refers to memory that is free while the installation runs. It is separate from the general requirement, which is that Claude Code needs at least 4 GB of RAM. If your server can't spare about 512MB at install time, stop other processes or add swap space before running the script again.